**How do I choose where Claude's sessions run for a Claude Tag Slack channel? Can it be our own runners?**

Set `settings.environment_id` on the `anthropic_beta_claude_tag_slack_channel` resource of the Anthropic Terraform provider. This string names the environment that Claude's sessions run in, and it accepts two kinds of identifier. One is an active environment of your organization, whose identifier starts with `env_`. The other is a self-hosted runner pool of your organization, whose identifier starts with `ccpool_`, provided that every member may use the pool.

Null clears the setting so that it is inherited. There is one exception to watch for: the API refuses to clear an `environment_id` that names a restricted runner pool. The apply then fails and changes nothing, and the fix is to add the stored value to `settings`.